# Decision guide: where should Claude Science run your code?

Claude Science, which you turn on in Claude, runs Python, R, and shell commands in Anthropic's cloud unless you choose your own compute: your computer, or a connected server, lab machine, or cluster. The cloud and your own computer differ in the ways below.

**Stay in the cloud for standard Python analysis.** NumPy, pandas, SciPy, Matplotlib, and other common scientific packages are ready there, and Claude can check for a package when you ask in a chat. R and extra installs require **Use the internet while making files** (**Allow network egress** in some accounts). An Owner controls that setting on Team and Enterprise plans.

**Choose your own computer when you want data to stay loaded longer.** Data remains loaded between steps while Claude works, but an idle chat may have its in-memory data cleared, after which Claude can load it again. Code running on your own computer keeps data loaded longer. Python and R are available there with common packages, and R downloads on first use. Claude can add other Python, conda, CRAN, and Bioconductor packages, downloading them when the same internet setting is on.

**Check for Bioconductor data packages first.** Packages of that kind, such as GO.db, don't work on your own computer yet.

**Weigh the limits before running code directly on Windows.** In that mode Claude can run R scripts with the R you installed yourself. Conda packages don't work yet, and neither does Claude Science's built-in R. There is also a risk to consider: malicious code could reach other websites.